A `client_id` that is an HTTPS URL prompts a supporting authorization server to look the MCP client up at that address. The server recognizes the URL format, retrieves a JSON metadata document from the URL, and checks both the metadata and the `redirect_uris`. In the 2026-07-28 Model Context Protocol specification, which defines authorization for HTTP-based transports, this registration mechanism is named Client ID Metadata Documents.